**Code review: an advisor-only agent that can do more than intended**

The pull request defines an agent in Claude Managed Agents (beta, header `managed-agents-2026-04-01`) on the Claude API, using the Python SDK's `client`. Its stated goal is a backend agent that writes all the code itself and asks an advisor model for guidance.

```python
agent = client.beta.agents.create(
    name="Backend engineer",
    model="claude-sonnet-5",
    system="You implement backend features end to end. Consult the advisor before major backend design decisions.",
    multiagent={
        "type": "multiagent_20261001",
        "advisor": {"type": "enabled", "model": "claude-opus-5-6"},
    },
)
```

**Comment 1: the call is valid, but it misses the goal.** With this type, `subagents` and `workflows` are enabled when omitted. The agent can therefore delegate to inline agents and start workflow runs, which are background programs that run many agents. Please use this block:

```python
multiagent={
    "type": "multiagent_20261001",
    "advisor": {"type": "enabled", "model": "claude-opus-5-6"},
    "subagents": {"type": "disabled"},
    "workflows": {"type": "disabled"},
},
```

**Comment 2: on leaving workflows enabled and confirming runs by hand.** Once dynamic workflows are on, starting a run is the agent's determination. We can influence it through the system prompt or by requesting a run in the `user.message` that describes the task. We could also ask the agent to lay out phases and agent counts and wait for our go-ahead, but the platform has no approval step before a run, so that stays an unenforced request. If runs are unwanted, disable the setting.

**Comment 3: on moving the advisor into `predefined_agents`.** Neither the `subagents` list nor the `workflows` list of existing agents can include the advisor. Wrapping it in an agent called `anthropic.advisor` fails too: the enabled setting reserves that name, and listing such an agent draws a 400 validation error.